Most of what a vending-machine company's payment server writes is routine, and only a handful of lines explain a failure. The developer's troubleshooting assistant currently cuts each log at a fixed length to save tokens, which often drops the useful part.

Programmatic tool calling on the Claude API allows filtering instead. Claude writes Python that runs in a code execution container (tool version `code_execution_20260120` or later), calls the log tool, and processes the text before it reaches the model's context window:

```python
server_id = "srv-01"
log_text = await fetch_logs({"server_id": server_id})
errors = [line for line in log_text.splitlines() if "ERROR" in line]
print(f"Found {len(errors)} errors")
for error in errors[-10:]:
    print(error)
```

The script keeps lines containing `ERROR`, then prints the count and only the last 10 matches. To make `fetch_logs` callable this way, the developer sets its `allowed_callers` to `["code_execution_20260120"]`.